**Q: New to MCP. What are my options for starting?**

Anthropic's October 31, 2025 article on the Model Context Protocol (MCP), the open standard that defines how LLMs communicate with external systems, lays out two paths, and the choice depends on your needs.

The first is to use Connectors in Claude. These are pre-built, so Claude gets instant access to tools, databases and applications once you add them.

The second is to build custom MCP connections. MCP is open-source, so anyone can adopt it to connect AI to applications. This path matters when an MCP server, the piece that makes an application's tools and data available to AI, doesn't already exist for what you want to connect.